A developer working on a library catalog assistant wants Claude's search calls to match the schema she wrote. She knows a switch exists for this but can't tell whether it belongs inside the schema or somewhere else.

The switch is strict tool use on the Claude API, and it sits at the top level of the tool definition. `"strict": true` is a sibling of `name`, `description` and `input_schema`, as in this Python tool definition:

```python
{
    "name": "search_catalog",
    "description": "Search the library catalog by title",
    "strict": True,
    "input_schema": {
        "type": "object",
        "properties": {"title": {"type": "string"}},
        "required": ["title"],
        "additionalProperties": False,
    },
}
```

She places this dictionary in the request's `tools` list. When the stop reason is `tool_use`, the call's `input` follows `input_schema`.